**Looking at production timing after the switch**

Eval passes supply the numbers that pick a faster Claude API configuration, but one more look remains once that configuration is live. The place to look is the production timing logs, and the figure to read is latency at the percentile that the results were compared on. In a measured latency-optimization search, this step comes after cutover to the chosen configuration.